**J.P. Morgan Asset Management (55ip) connector**

The J.P. Morgan Asset Management (55ip) connector is one of the new connectors in Claude for Financial Advisors, Anthropic's suite of connectors and workflow skills for advisors. It extends tax transition technology to Claude. Advisors can use it to evaluate the tax impact of moving a client's holdings into a new portfolio.